Uncapped liability, immediate deletion, a hard commitment to one data center, per-subprocessor approval, breach windows tighter than the team can meet, and on-site audits without notice are offered as placeholder examples of terms a processor would never accept. They correspond to six rows: liability for data, deletion on termination, data location, subprocessor changes, breach notification, and audit rights. These rows form the processor-side table for customer data processing agreements (DPAs) in the practice profile template of privacy-legal, a plugin in Anthropic's claude-for-legal repository.